After years running device studies, a clinical researcher moves to a drug program and assumes a low-risk product might skip the FDA filing before human testing. Anthropic's clinical-trial-protocol skill, in the anthropics/healthcare repository, corrects that assumption in its notes for Claude. For drugs and biologics, the regulatory pathway determines everything. An IND, submitted before Phase 1 trials begin and followed by a 30-day FDA review period, is required for all investigational drugs and biologics, with no equivalent of the NSR exemption available under the device IDE rules. Whether the drug is a new chemical entity (NCE) affects both exclusivity and data requirements. ICH guidelines are mandatory for protocol design; the skill names E6, E9 and E10. The skill is not medical, legal or regulatory advice.